"Claude Opus 4.8" is the human-readable name that belongs to the model ID `claude-opus-4-8`, and Python code can obtain both strings with one Models API call. The friendly name comes back as `display_name` and the ID as `id`, on the object returned for that single model. In the Anthropic Python SDK, the call that does this is `client.models.retrieve()`:

```python
m = client.models.retrieve("claude-opus-4-8")
print(m.display_name, m.id)  # Claude Opus 4.8 claude-opus-4-8
```